**Q: My PostToolUse hook on Claude Code's `Agent` tool crashes now and then because `usage` isn't there. Why would a subagent call have no token data?**

That subagent is running in the background. For background subagents, the `Agent` tool returns when the task moves to the background: immediately for a background launch, or at the transition when Claude Code backgrounds a foreground task mid-run. As a result, `tool_response` has no usage fields. It contains `status: "async_launched"`, `agentId`, `description`, `prompt`, `outputFile`, and `resolvedModel`. Foreground subagents report `status: "completed"`, so check the status first:

```python
import json, sys

response = json.load(sys.stdin)["tool_response"]
if response["status"] == "completed":
    usage = response["usage"]
```